Guides in the legal-clinic plugin of Anthropic's claude-for-legal repository are organized by practice area, and a clinic supervisor can keep several of them, one for each area. A guide can be changed in two ways: edit the file directly, or revise one of its parts by running the command again.

```
/legal-clinic:build-guide
```

The plugin's student-facing skills read the guide before they produce output. Students see a change the next time they run a clinic command for the practice area that the guide covers.